A hook can bypass your proxy even though it was told which proxy to use. That happens when the program ignores `HTTPS_PROXY`, `HTTP_PROXY` and `NO_PROXY` and the network permits direct connections. Those three variables are what hooks and other locally launched programs receive from the agent, the Claude Code engine that runs sessions in Claude Desktop on 3P. To rule out direct connections, block direct egress at the firewall or secure web gateway and allow only the proxy.